**Tutorial: porting one Python script from the Google managed offering**

Suppose a script summarizes support tickets through Claude Models on Google Cloud (Google managed). The goal is to run it on Claude Models on Google Cloud (Anthropic managed), where Anthropic runs the Claude API. The script starts like this:

```python
from anthropic import AnthropicVertex

project_id = "MY_PROJECT_ID"
region = "global"

client = AnthropicVertex(project_id=project_id, region=region)
model = "claude-haiku-4-5@20251001"
```

**Prepare the environment.** Finish every account setup step, grant `roles/claude.user` to the identity that runs the script, and set the project and workspace ID as environment variables. Then install the SDK package that provides the new client.

**Edit the opening lines.**

```python
from anthropic import AnthropicGoogleCloud

client = AnthropicGoogleCloud()
model = "claude-haiku-4-5-20251001"
```

Two things changed. `AnthropicGoogleCloud()` is created with no project or workspace ID, since it reads both from the environment variables. The model ID also swapped its `@` for a hyphen, an edit required for any model earlier than Claude 4.6.

**Leave the rest alone.** Messages API calls stay as they are, apart from model IDs and any features the new offering doesn't support, so compare the script's features with the supported ones.

**Test.** Send a simple test request to confirm the setup, then run the script itself. Before production traffic moves, review the rate limits of the Anthropic managed offering. A workload that relies on a zero data retention (ZDR) arrangement also calls for a review of the data retention terms before it moves.